**Research preview MCP tunnels in claude.ai: identifying signs**

A research preview tunnel is an MCP tunnel in claude.ai whose tunnel page looks different in at least one of three ways. The page shows a **Beta** badge, shows **Beta token**, or lacks a **Connect tokens** section. Anyone in Claude Enterprise who already has such a tunnel should read the guidance on upgrading from research preview before adding another MCP server to it.